**Q: A colleague told me that the frontend-design skill has Claude look at screenshots of its own UI while it works. Is that true?**

Your colleague is right, with one condition. The frontend-design skill in Anthropic's claude-plugins-official repository instructs Claude to critique its own work as it builds, and to take screenshots for review if the environment supports that. The screenshots therefore depend on the tooling available, while the instruction to self-critique carries no such condition.

The skill gives its reason for screenshots in a short line: "a picture is worth 1000 tokens." Note the timing as well. The critique is meant to happen during the build, so it isn't reserved for a final check once the code is finished.